**`"permission_policy": {"type": "auto"}` and the scopes it can cover**

`"permission_policy": {"type": "auto"}` switches on server-side evaluation of tool calls in Claude Managed Agents. Placed in a toolset's `default_config`, it covers the whole toolset; placed in a `configs` entry, it covers one tool. It is valid on the agent toolset (`agent_toolset_20260401`), on an `mcp_toolset`, and on a custom tool.

```json
{
  "type": "agent_toolset_20260401",
  "default_config": { "permission_policy": { "type": "auto" } },
  "configs": [
    { "name": "web_fetch", "enabled": false },
    { "name": "web_search", "enabled": false }
  ]
}
```

On an `mcp_toolset`, this setting allows calls to a third-party service to run while no one reviews them.